Thinking blocks, which hold a model's earlier reasoning in a conversation, transfer between Claude Fable 5.2 and Claude Opus models in only some directions:

| Switch | Earlier reasoning |
|---|---|
| Claude Opus 5.5 to Claude Fable 5.2 | Kept |
| Claude Fable 5.2 to Claude Opus 5.6 | Kept |
| Claude Opus 5.6 to Claude Fable 5.2 | Dropped |
| Claude Fable 5.2 to Claude Opus 5.5 | Dropped |

The API raises no error when it drops Claude Opus 5.6's blocks on a move to Claude Fable 5.2. A conversation on Claude Opus 5.6 that needs its earlier reasoning should be finished on that model.